**Q: I'm building a Cowork plugin with a hook that runs a script. Can I just put the full path to the script on my machine?**

No. The create-cowork-plugin skill, part of the cowork-plugin-management plugin in Anthropic's knowledge-work-plugins repository, tells Claude never to hardcode absolute paths. Every path that points to a file inside the plugin, whether it appears in a hook or in an MCP config, should use the `${CLAUDE_PLUGIN_ROOT}` variable. The skill names two cases specifically: script paths in the hooks config at `hooks/hooks.json`, and local MCP server paths in `.mcp.json`. Its best-practice list repeats the rule under the heading of portability.